**Glossary: agent, environment, session and event in Claude Managed Agents**

These four terms have precise meanings in Claude Managed Agents, Anthropic's beta harness for running Claude as an autonomous agent. The entries run from the smallest unit to the most reusable one.

**Event.** A message that travels between your application and the agent. User turns, tool results and status updates are all events. The Managed Agents service holds on to the event history, so an application can fetch the complete record instead of depending on what it captured while the work was under way.

**Session.** An agent instance that is actually running inside an environment. You start one by referencing an agent and an environment configuration. A session carries out one specific task and generates outputs. If the agent is a job description, the session is the job being done.

**Environment.** The configuration that determines where sessions run. It takes one of two forms. An Anthropic-managed cloud sandbox is secure, comes with packages preinstalled and has network access. A self-hosted sandbox runs on infrastructure that you control, and it is the form suited to compliance or data-residency requirements.

**Agent.** The definition that groups five things: the model, the system prompt, the tools, the MCP servers (connections to external tool providers) and the skills. You create it a single time, and sessions refer to it by ID from then on.

**The terms in one example.** A log-analysis agent is defined on Monday. On Tuesday and again on Friday, the application starts a session that cites the agent's ID and a cloud sandbox environment. Each session analyzes a different log file, and each instruction from the application arrives as an event. The agent definition was written once, while two sessions did the work.